A merchandising planner sitting in on an agent-building exercise has two worries from her own job. Sale months tend to empty the shelves, and managers complain when the weekly summary is no use to them. She asks whether the exercise tests for either.

The StockPilot workshop, part of Anthropic's Code with Claude 2026 materials, has a task for each among its 12 evals. R8 is a promo-month forecast, and the business question attached to it is "Do we under-stock the promo?" R9 is the weekly report, which checks whether leadership gets a usable report. R9 is slow, taking about 8 minutes, so the workshop suggests skipping it when verifying the first build cycle even though it flips there. Baseline numbers for R9 are already stored in `evals/baseline_starter.json`.